Loomi Connect is a plugin listed in the Claude marketplace. Its listing describes it as "Bloomreach's layer for exposing commerce intelligence, marketing, analytics, and search." Once it is added to Claude, the plugin lets Claude work with a user's Bloomreach Marketing account and Bloomreach Search account, so both of those Bloomreach products are reachable through the one plugin.